Noor, a directory administrator at a hotel chain, has Microsoft logins working for Claude and now wants assigned staff to be added automatically. SCIM provisioning from Microsoft Entra ID does this. It is available only on Claude Enterprise plans and eligible Console organizations, and it needs an Entra ID P1 or P2 license. Her chain qualifies, so in the Claude application in Entra she:

1. Opens **Provisioning → Get Started**.
2. Sets **Provisioning Mode** to **Automatic**.
3. Enters the **Tenant URL** and **Secret Token** from the WorkOS setup flow in Claude's Identity and access settings.
4. Clicks **Test Connection**.
5. Checks under **Mappings** that the email attribute points to the same field as the single sign-on (SSO) email claim, typically `user.mail`.
6. Sets **Provisioning Status** to **On** and saves.

Those two email attributes must be identical, or logins can fail.